**Q: Am I right that I shouldn't lean on `window.open` for links in a Zoom App?**

Yes, that's right. Zoom's embedded browser, where a Zoom App's frontend runs, has only limited `window.open` support. The Zoom Apps architecture reference in the partner-built Zoom plugin (Anthropic's knowledge-work-plugins repository) says to use `zoomSdk.openUrl()` instead, a method of the `@zoom/appssdk` SDK that connects the frontend to the Zoom client. Two other limitations of this browser are listed alongside it: browser extensions aren't supported, and there is no access to browser-level storage across different apps.